A `GetFinalMessage()` method is absent from the stream type in the Claude API Go SDK, so it cannot be called on the result of `client.Messages.NewStreaming`. The complete message has to be assembled by the caller. That is done by accumulating: each event from the stream is passed to `message.Accumulate`, where `message` starts as an empty `anthropic.Message`.

```go
stream := client.Messages.NewStreaming(ctx, params)
defer stream.Close()
message := anthropic.Message{}
for stream.Next() {
    if err := message.Accumulate(stream.Current()); err != nil { log.Fatal(err) }
}
if err := stream.Err(); err != nil { log.Fatal(err) }
```